Waiting will not revive a Claude Managed Agents session that stopped over a web tool setting, because no retry takes place. This happens when a value accepted earlier is no longer valid at the moment the session first initializes web search or web fetch and checks the config again. The developer applies the corrected value to the session's tools, makes the same change on the agent for the sake of future sessions, and then sends another `user.message`. The signal to watch for is a `session.error` event followed by the session going `idle`.